The slow-command reminder, a system message telling Claude Opus 5.6 to make slow tests, builds, and scripts finish sooner, follows three delivery rules in an application that calls the Claude API. It is sent whenever a command takes longer than 15 seconds. It goes out at most once per minute. Once sent, each copy remains in the conversation history instead of being removed. The message begins:

```text
One of your commands was slow.
```